A chart, table, or stat card, paired with a short written summary, is what Claude sends back when someone on the Enterprise plan asks a plain-language question about their organization's usage. The reply therefore combines a data display with a brief piece of text. Anthropic describes this response format for Analytics Chat, its feature for usage questions in Claude.